Members' ability to create Claude Security projects is controlled by an organization setting named "Create projects". While it is unset, its default applies, and the Claude Compliance API represents that unset state as null in `current_value` or `previous_value`. A change to the setting is found by calling `GET /v1/compliance/activities`, opening a `ClaudeOrganizationSettingsUpdated` activity, and looking in `updates` for the type `claude_security_create_projects_enabled`.